Lena, an indie game developer, spends an afternoon tossing ideas for an inventory screen at Claude Code. She reads every reply, keeps a line or two, and asks for another take. The pauses between replies are breaking her rhythm.

She can lower effort, which is Claude Code's main control for how long Claude thinks, by typing this in the session:

```
/effort low
```

Low effort suits rapid back-and-forth in which the person reviews each result anyway. Brainstorming is one example; a first sketch or a rename across a few files are others. Claude hands Lena a starting point sooner. Because she is steering every step herself, longer deliberation would have changed little apart from how long she waited.